**Doppel and Social Engineering Defense**

Doppel is a social engineering defense platform that is powered by Claude and listed on Claude Marketplace. Its listing calls it "the agentic platform for Social Engineering Defense" and names three things it protects: people, AI agents, and brands. The threats it is meant to counter are multi-channel phishing, impersonation, and fraud, and the stated goal is to stop phishing against an organization's people and AI agents before it becomes a breach.

Three defenses make up the platform, as the listing describes it, and each works at a different place. Digital Risk Protection is directed at the attacker and dismantles attacker infrastructure. Email Security defends the inbox. Human Risk Management is directed at the targets and hardens the people and agents that attackers go after.

These three are not presented as separate tools. They share one component, which Doppel calls the Superintelligence Layer. The listing's claim is that, because of this shared layer, "a threat seen anywhere strengthens defenses everywhere," and that this breaks the social engineering attack chain before phishing becomes a breach.

Claude's stated role is in the architecture. Claude powers what Doppel calls its self-healing architecture, and the listing says the result is that a customer's security stack gets stronger with every decision. The rationale offered is that attacks are becoming more sophisticated, so defenses should as well.